# Questions and Answers: Keeping Eval Rounds Comparable Across a Long Claude Hill-Climb

Hill-climbing a Claude-powered app (`/claude-api hillclimb`) means changing the app and re-running a fixed eval over many rounds. A single run can take minutes to hours, so the loop has to measure consistently from start to finish and survive interruptions.

**What has to be true before any rounds are compared?**
The eval itself must be trustworthy, and that is established ahead of the first round. Two proofs are needed: the mechanism being tuned is really connected, and the headline number can be recomputed from raw per-case results. Without them, the loop may be optimizing a disconnected mechanism or a wrongly aggregated figure, and it ships nothing of value.

**What can break comparability later?**
A mid-loop shift in how the serving platform or the harness executes cases. Environment reuse, batching and defaults are examples. Pinning the runner and its dependencies for the whole loop is the guard against this.

**Is pinning enough?**
Semantics that the results rely on should also be verified. If each case is supposed to get its own environment, the run artifacts should show that it did.

**What does a new session need after an interruption?**
It reads `_state.json` and the `vN/` directories, which hold the individual rounds, and resumes where the last session stopped. This works only when state is written after each round instead of once at the end.

**What if the proposer/analyzer is a separate long-lived session?**
That component, which proposes the changes, has working artifacts of its own: the traces and scores handed to it and its reasoning for each change. Store them under the flow directory, which holds the loop's files, so that the proposer can be reconstructed as well as the scores.